**Drawing arrows to the right recipient**

For an internal demo, Rashid wants a diagram of how work flows among the agents in his procurement bot, which runs on Claude Managed Agents. He has been reading message text to work out who each note was meant for.

The destination is recorded on the event itself. When one agent messages another, the sender's output stream gets an `agent.thread_message_sent` event, a type that the Claude API's beta List Events endpoint (`GET /v1/sessions/{session_id}/events`) returns. Its `to_session_thread_id` holds the public `sthr_` ID of the thread the message was sent to. Its optional `to_agent_name` gives the name of the callable agent on the receiving end.

One case needs care: `to_agent_name` is absent when the message went to the primary agent. Rashid can key his arrows on `to_session_thread_id` and label unnamed recipients as the primary agent.